An aquarium's feeding-schedule helper has one ID saved in a Java config file, the one returned when the assistant was first created. Building the "ask" feature, the developer assumes that a keeper's question should be delivered to that ID, as if writing to the assistant by name.

The saved value identifies the agent, which in Claude Managed Agents is the persistent object with the model, system prompt and tools. It is used for starting sessions through `client.beta().sessions().create`. A user message is addressed to a session instead, so the Java SDK's beta `send` call takes `session.id()` as its first argument:

```java
client.beta().sessions().events().send(session.id(), EventSendParams.builder()
    .addEvent(BetaManagedAgentsUserMessageEventParams.builder()
        .addTextContent("Draft Friday's feeding plan for the ray tank")
        .build())
    .build());
```

The session's event stream should be opened ahead of this call, since it delivers only the events that occur once it is open.